Accounts that a Tres Finance organization lacks are added by hand in its ERP system, such as NetSuite, working from a list Claude provides with a recommended type for each. After creating them, the user refreshes the chart of accounts in Tres so the additions become visible. Claude then fetches the updated list over MCP with the `integrationAccount` query it used during initial data collection:

```graphql
query {
  integrationAccount(isDeleted: false, limit: 500) {
    totalCount
    results { name value type }
  }
}
```

This sequence belongs to the account gap analysis in the TRES Finance plugin's `tres-erp-rule-suggestions` skill.